**Version requirements for two Remote Control features in Claude Code**

Two minimum versions matter for Remote Control features listed in the Claude Code 2.1.345 release (December 10, 2026). With v2.1.340 or later, and in a session where fast mode is available, the model menu at claude.ai/code includes the Fast mode switch. With v2.1.339 or later, most new Remote Control sessions show a place to type in the panel of a subagent that is running, as most new cloud sessions also do: the subagent message box.